# DoorDash and AI by the Numbers: Figures from Andy Fang

DoorDash co-founder and CTO Andy Fang used several figures when he talked about AI with Boris Cherny, creator of Claude Code at Anthropic, in an Office Hours interview. Each is listed here with the claim that it supports.

**3 to 5 people.** This is the team size that Fang singled out. He said there is now much more that such a team can do, and that it is worth investing in making the unit move as fast as possible.

**3 to 5 times faster.** Fang framed this as a condition. If the small team can be brought to work at that speed, he said, the result is "totally game changing for the org."

**10% more productive.** Speaking of knowledge work, Fang said that lifting everybody's productivity by even this much would be huge at DoorDash's scale. He therefore sees value in raising the floor, while noting that workflows specific to a domain still need a lot of exploration.

**Tens of thousands of merchants.** DoorDash's sales teams do outreach at this volume, which Fang called a lot of manual work. He offered it as an example of what lies beyond email triage with Cowork, where he said the company was just scratching the surface. AI could streamline that outreach and make it more accurate, vetted and consistent.

**Code throughput.** Fang said that return on investment is more straightforward to assess in engineering. He treats throughput as imperfect and gameable, but directionally correct in many ways. Since the same project can get done faster with fewer people, he wants existing staff to use AI as much as they can.